While building a recipe-development assistant for a bakery, Noor got stuck on bookkeeping. Her app has a summary of the chat, but it can't tell which messages the summary already covers or how much the conversation has grown since the summary was written.

The Python class `InstantCompactingChatSession`, from the Claude Cookbook recipe "Session memory compaction" (Anthropic SDK, `claude-sonnet-4-6`), tracks both with two attributes alongside its session memory, the summary maintained in the background:

```python
self.last_summarized_index = 0
self.tokens_at_last_update = 0
```

`last_summarized_index` is the index of the last message included in the session memory. `tokens_at_last_update` records the token count at the most recent memory update. The class subtracts it from the current context size to see whether enough new tokens have arrived to trigger another background update, measured against `min_tokens_between_updates` (default 2000).